Terminal49, a plugin for Claude that tracks ocean shipments and containers, provides 13 tools. Its Claude marketplace listing names them in this order:

```
get_container
get_container_route
get_container_transport_events
get_shipment_details
get_supported_shipping_lines
list_containers
list_shipments
list_tracking_requests
search_container
track_container
list_parties
summarize_containers
search_docs
```

Five of the names begin with `get_`, four with `list_` and two with `search_`, and the remaining two are `track_container` and `summarize_containers`.